Someone creating a new ONLYOFFICE Apps plugin, scaffolding one, or extending or changing an existing one is working with the Plugins SDK. ONLYOFFICE Apps is the current name of what was DocSpace. In the Claude marketplace, the ONLYOFFICE Developer Tools plugin carries a skill that can build such plugins, audit them and explain them, and that skill is `apps-plugin-sdk`.